A contractor named Ingrid has inherited a large logistics codebase and needs to change one old function. She doesn't know what calls it or what else her edit might touch.

Structural code questions like these are the purpose of `cognee-code`, a component of the Cognee Memory plugin for Claude Code. It works in two steps. First it indexes a code repository into Cognee's code graph. Then it queries that graph deterministically, covering callers, impact analysis, paths and endpoints.

Ingrid would begin with the kind of request the component's description gives as an example: "index this repo". Once the repository is in the code graph, her two questions line up with two of the listed query types. A callers query addresses what calls the function, and impact analysis addresses what her change could affect.